**Pinning a chat and a connector app in Claude's new sidebar**

I'd love to keep my recipe chat and one of my connected apps always at hand. I'm on Free and pretty new to all this. How does pinning work?

**Answer:** In Claude's new look, a beta layout for the web and Claude Desktop, pins collect under Pinned at the top of the sidebar. For the chat, hover over it, click the three-dot menu "···," and select "Pin." Connector apps take a different route: hover over Library, click "+," and choose "Pin to sidebar." Two limits apply to apps. Some Free accounts don't have that "+," so you may not see it, and health and banking apps can't be pinned yet.